# Worked example: a Claude Code session that watches CI

A developer asks Claude Code to fix a flaky test, start a local server as a background shell command, and recheck CI with `/loop`. She moves the session to the background with `/background`, where the supervisor, Claude Code's background service, hosts its process.

**Progress notes.** She tells Claude to write updates to a file under `$CLAUDE_JOB_DIR/tmp`. Editing `state.json` would not work: files under `~/.claude/jobs/<id>/` aren't a stable interface, and values written to `state`, `detail`, `tempo` or `needs` are overwritten on the next update.

**Checking in.**

```bash
claude agents --json --all | jq '.[] | {id, state, status}'
```

The session shows `state` as `working` although `status` isn't `busy`. That is consistent. `working` also covers the gaps between steps the session drives itself, such as a `/loop` iteration or a wait on CI, and `status` tells whether the process is `busy` right now. An error ending the task would read `failed`, and a stopped session would read `stopped`.

**A manual `kill`.** Suppose she kills the process. A running supervisor can restart a process that exits unexpectedly, but it doesn't restart a killed session that was backgrounded with `←` or `/background`. She opens agent view with `claude agents`, selects the row and presses `Enter`.

**What carries over.** When a session's process stops or restarts, background shell commands and background subagents that Claude started move to the next process. Monitors and shell commands started by a subagent stop, and a dynamic workflow continues only if Claude relaunches it.

**Cleaning up.** Deleting the session stops carried-over work such as the server. Setting `CLAUDE_CODE_DISABLE_BG_EXIT_HANDOFF` to `1` makes a session's process stop the commands it started rather than carry them over.